Does the research agent get to open the pages that its own web searches turn up? Hana, a market analyst, puts that question to the colleague who manages her firm's Claude Managed Agents setup in Terraform.

Her colleague looks the agent up through the `anthropic_beta_agent` data source of the Anthropic Terraform provider, which is in public beta. The relevant read-only block is `web_fetch.url_sources.server_tool_results`, found under `tools.agent_toolset_20260401.configs`. It reports which of two tools, web_search and web_fetch, produce results that contribute URLs the agent's web_fetch tool may fetch.

For Hana's agent the block comes back null. Null means it was never set, and an unset `server_tool_results` allows both: links in web_search results and links in web_fetch results. Custom tools are not covered by this block; their results are reported separately in `client_tool_results`.